# Weak Card, Strong Card: A Comparison

The flashcards skill in the `law-student` plugin of Anthropic's anthropics/claude-for-legal repository assigns synthesis to outlines and memorization to flashcards, on the view that the bar exam and most law school exams reward fast rule recall. It makes cards from outlines, notes or casebook excerpts, spaces the drilling lightly, and tracks what has and has not stuck. Its four card-writing rules separate a weak card from a strong one.

| Rule | Weak | Strong |
|---|---|---|
| One concept per card | "Elements of negligence" packed into 1 card | The same material as 4 cards |
| Front is a question, not a topic | "Negligence duty" | "What are the four elements of negligence?" |
| Back is a rule, not a paragraph | A paragraph-length answer | The answer split into multiple cards |
| Cite the card's origin | No reference | A reference that can be re-checked during drill |

The card format reflects these rules. Each card is a markdown block headed `### Card [N]`. Its Q field holds one concept, and its A field holds the rule in one or two sentences. Source records an outline section, casebook page or class note date. Bucket, the group that tracks recall, begins at `new`. Last reviewed starts as a dash, Next review is set to today's date, and an optional Notes field carries distinctions, exceptions and traps.

Cards also differ by where their content came from. One built from material the student provided takes its Q and A from that material. One that Claude generates from its own knowledge, without such material, is to carry `[VERIFY: rule — confirm against source]` if Claude is not fully confident of the rule. Where Claude knows an area poorly, the skill prefers a smaller deck to an invented one, reasoning that 8 good cards beat 20 of which 5 are wrong.